**Worked example: one request through a Claude Enterprise MCP tunnel**

An organization on Claude Enterprise has an MCP tunnel, which links claude.ai to private Model Context Protocol (MCP) servers. Its tunnel domain is `abc123.tunnel.anthropic.com`. One MCP server listens at the path `/mcp`, and the stack has a route to it named `docs`. Route names turn into subdomains of the tunnel domain, so the connector URL is:

```
https://docs.abc123.tunnel.anthropic.com/mcp
```

Before any member uses the connector, the tunnel client, `tunnel-client`, has already opened outbound connections from the organization's network to Anthropic, using a connect token. It stays connected.

A member then uses the connector in claude.ai. Claude's request arrives at the tunnel client in encrypted form, and the tunnel client passes it on, still encrypted, to the proxy, `mcp-proxy`. The proxy decrypts the request, compares its hostname with the routes, finds `docs`, and sends the request to the internal URL configured for that route. The server's answer travels back the same way: to the proxy, then encrypted to the tunnel client, then to Claude.

TLS covers the stretch from Anthropic to the proxy. The last hop depends on the route, whose target can be an HTTP or an HTTPS URL. If `docs` points to an `http://` URL, traffic between proxy and MCP server is unencrypted.

The tunnel serves only the organization that created it. It does not authenticate callers, so the MCP server should require OAuth itself. Where the authorization server is private as well, OAuth sign-in can be set up through the tunnel.